One config file at a hotel-booking startup holds a single `model` string that every environment shares. That worked while the guest-message assistant ran only on the Claude API. A second deployment now goes through InvokeModel on Amazon Bedrock, and the developer needs to know what string belongs there.

Claude Haiku 4.5 has a different identifier depending on where the call goes, so the config needs an entry per platform:

| Where the request goes | Model ID |
| :---- | :---- |
| Claude API | `claude-haiku-4-5-20251001` |
| Amazon Bedrock | `anthropic.claude-haiku-4-5` |
| Amazon Bedrock, `bedrock-runtime` endpoint | `global.anthropic.claude-haiku-4-5-20251001-v1:0` |

InvokeModel and Converse both live on the `bedrock-runtime` endpoint, so the third row applies to the new deployment. The shorter `anthropic.claude-haiku-4-5` is easy to pick by mistake because it is also a Bedrock ID, but it is not the one listed for `bedrock-runtime`.